After a company reports, an analyst note needs to say if new risks have appeared and if the known ones have eased or grown. Half a page is set aside for that short assessment, next to 1-2 embedded charts: valuation vs. historical (Chart 7) and a comparison of estimate revisions (Chart 8). In the report-structure template of the earnings-analysis skill, from the earnings-reviewer plugin in the anthropics/financial-services GitHub repository, that half page is the Risks Update on pages 6-7 of the earnings update report.